**Profiling Claude API spend: why measurement comes first**

Cost work on a Claude API project begins with a profile, which is an account of where the tokens and dollars go. The profile can be measured from usage reports or estimated by reading the request-building code. Measurement is the preferred route whenever the organization's access permits it, and reading code is the fallback. Under either method, the shape of the workload determines which cost levers pay off. A list of available optimizations says little until the traffic is known.

The measuring instrument is the Usage and Cost Analytics API. Which credential opens it depends on the type of organization and on the platform, and an individual account has no such credential at all. Its requests read reports and never call a model, so pulling a profile consumes no tokens.

A measured profile answers four questions without guesswork:

1. What is the real cache hit rate? It comes from comparing `cache_read_input_tokens` with uncached input.
2. How much traffic already runs on the batch tier?
3. How do input and output balance?
4. Which models, API keys and workspaces account for the spend?

One check belongs before any conclusion. The reports describe the entire organization, and that includes Claude Code and Console use alongside the application under review. An API key that several projects share mixes their traffic, which leaves no way to attribute a read to one project. The measured footprint should therefore be compared with the project's code: the same models should appear, at a believable order of magnitude. Optimization effort is allocated by what the audited project spends, and the organization-wide blend is a different number.